**Q: I've read that Claude for Manufacturing refuses secrets typed into chat. My understanding is that our labor rate is handled differently and actually gets saved. Do I have that right?**

You do. The plugin distinguishes the two: a rate is not a credential but the plant's answer to a question the `onboarding` skill asks, and it is stored. A rate given in onboarding step 10, or in a step 10 update (including *"our labour rate is X, write it into the config"*), goes into the approval draft, is shown there once, and is written only after a yes. That draft is the one place in the conversation where a typed rate is restated; elsewhere it is "the rate you gave." The exception is a rate already set in the environment, which is not stored.